**Running the file transfer test in Claude Code**

The file transfer test for a connector takes place at the Claude Code prompt. Ask Claude to send a test file to your MCP server's tool, using a file in the folder where you started Claude Code, or ask it to get a file from the tool. When Claude asks, approve the tool call and the transfer. After an upload, the file is in your product. After a download, your storage has served a `GET` for the file. The feature uses an experimental MCP extension.